Sending a user to Zoom for authorization means building a URL on `https://zoom.us/oauth/authorize` with six query parameters:

```javascript
const url = `https://zoom.us/oauth/authorize?` +
  `client_id=${process.env.ZOOM_APP_CLIENT_ID}` +
  `&response_type=code` +
  `&redirect_uri=${encodeURIComponent(process.env.ZOOM_APP_REDIRECT_URI)}` +
  `&code_challenge=${challenge}` +
  `&code_challenge_method=S256` +
  `&state=${state}`;

res.redirect(url);
```

Here `challenge` is the SHA-256 of a code verifier, encoded as base64url, where the verifier is `crypto.randomBytes(32)` in hex. The `state` is 16 random bytes in hex. Both the verifier and the state are saved in the session before the redirect. In the Zoom plugin's Hello World Zoom App, this work belongs to the `/install` route.